**I pasted a web address into the base64 `data` field**

*Total beginner. I want Claude Opus 5.6 to look at a picture that's online. Is there a proper way to give it the address?*

There is. An `image` content block in the Claude API has a source type, and for an image hosted online you choose `url` in place of `base64`. The `base64` type is for encoded image bytes embedded in the request.

Two conditions apply. An organization admin can turn off **Allow images and PDFs by URL** in the Claude Console, and then a Messages API request with a `url` source fails with `organization_media_urls_disabled`. Also, Amazon Bedrock and Claude Models on Google Cloud (Google managed) accept base64-encoded sources only.